An entry under `enabledPlugins` in a Claude Code settings file is only the first of three steps toward a working plugin. In the declared stage, settings say the plugin should be on. In the fetched stage, Claude Code has downloaded it to disk under `~/.claude/plugins/`. In the loaded stage, the running session has picked it up. A plugin can reach one stage and not the next, so when its behavior doesn't match what the settings file suggests, work out which of the three stages it got to.